Content blocks in a Claude Fable 5.2 Messages API response should be selected by `type`, because `thinking` blocks can precede `text` blocks. Code moved from Claude Opus 4.8 that reads `content[0].text` needs a filter instead, as in this Python line:

```python
answer = "".join(b.text for b in response.content if b.type == "text")
```

Any code that parses the `thinking` field must treat it as display text only. To receive readable summaries in it, set `thinking.display` to `"summarized"`.